**Expiry and `Delete`: two different tools in the Claude Files API for Go**

A file's life in the Claude Files API starts with `client.Files.Upload` in the Claude API Go SDK (1.65.0 or later). The call takes a context and an `anthropic.FileUploadParams` struct and returns metadata plus an error. There is no `New` or `Create` for this job. A developer who no longer needs a file has two mechanisms to think about, and they are easy to confuse.

The first is expiry. It is decided in advance, through the `ExpiresInSeconds` field of the upload parameters, and nothing can alter it after the upload. Its visible effect falls on the Claude API's messages: once the file has expired, a message request that references it fails. A study app that uploads a set of lecture notes with a one-week expiry therefore has to expect errors if a student opens the same conversation in week two and the request still points at that file.

The second is `client.Files.Delete`, a call that the program makes at a time it chooses. It sits beside three other management methods, `client.Files.List`, `client.Files.GetMetadata` and `client.Files.Download`. The study app could use `List` at the end of a term to see what it has stored and call `Delete` for the notes from finished courses.

The two should not be treated as equivalents. Setting an expiry does not guarantee that the file is deleted, so a failed message request shows that the file can no longer be referenced and should not be read as proof of removal. A design that depends on expiry for data handling needs a reading of the File expiration section at `https://platform.claude.com/docs/en/build-with-claude/files.md` before it is adopted.